"Not found" is the entire complaint from a ferry-timetable assistant after its developer retyped a line in the configuration file. The network is fine, the credential is fine, and nothing else changed.

The retyped line held the model ID, the string in the request's `model` field that selects a Claude model. A typo in that string makes the Claude API answer with a 404 (`not_found_error`). A 404 is not retryable, so sending the request again achieves nothing. The developer needs to correct the value to a valid ID, such as this one for Claude Opus 5.6:

```json
{"model": "claude-opus-5-6"}
```

If the spelling turns out to be right, the remaining causes of a 404 are an unknown endpoint or a model that is not available to the organization.